The tools that an MCP connection supplies can differ from one request to the next when the list isn't pinned. Content at a URL can change as well, and a proxy can alter a request in transit. Each of these can modify the tool list, the system prompt or earlier turns of a Claude API conversation. For a preserved-thinking model such as Claude Fable 5.1, whose `thinking` blocks must match what preceded them, these are indirect changes, and they make a preserved-thinking migration relevant.